**Q: The Claude in Foundry tools webinar is only about MCP, right?**

No, the MCP connector is one of five tools it covers. The on-demand webinar "Claude in Microsoft Foundry: Tool Integrations in Practice" explains how each of these works on Claude in Microsoft Foundry hosted on Azure:

1. Tool search
2. The MCP connector
3. Web search
4. Web fetch
5. Structured outputs

In the session's agent build, the MCP connector is the piece used to call an external tool, while tool search picks the right tool and structured outputs shape the result. Beyond describing how the five work, the webinar also explains how viewers can confirm that their own setup is correct.